Staff at a theater company keep asking the help desk how long their Claude chats are kept. Amara wants the help desk's FAQ widget to print the current answer instead of a number someone typed last year.

For a Claude Enterprise linked organization, the Compliance API's effective organization settings endpoint (`GET /v1/compliance/organizations/{org_uuid}/settings`) can return it in the `data_retention_periods` row. The row's type is `data_retention`, so its `value` is an object. A fixed 90-day chat window looks like this:

```json
{
  "name": "data_retention_periods",
  "type": "data_retention",
  "value": {"chat": {"type": "fixed", "timescale": "day", "duration": 90}}
}
```

The widget reads `duration` together with `timescale` to print "90 days." If Amara adds content redaction to the FAQ, `content_redaction_enabled` is simpler: a `boolean` row, with a `value` such as `true`. Either row is omitted if the organization's administrators can't change that setting.